The `usage` object of a Claude Messages API response includes a thinking count, nested under `output_tokens_details` as `thinking_tokens`. It shows how much Claude thought on that request, which is useful under adaptive thinking, where Claude picks the amount itself and the developer sets no budget.

```json
{
  "usage": {
    "output_tokens": 505,
    "output_tokens_details": {
      "thinking_tokens": 163
    }
  }
}
```

Here the response reports 505 output tokens and 163 thinking tokens.